**Worked Example: One Claude Project Asks Another a Question**

This example follows a user through messaging between projects, the beta capability for Claude Projects that Anthropic announced in its changelog on December 22, 2026. The capability applies to people who run more than one project, and it lets one project message that person's other projects.

*The setup.* The user keeps two projects, one named Website launch and one named Newsletter. These are the names that appear in the image Anthropic published with the announcement.

*The first message.* Website launch has a question for Newsletter. Since this is the first time the project has messaged another project, the user is asked for permission and shown two choices: "Allow once" and "Always allow." The user selects one of them.

*The reply.* Newsletter answers, and the answer comes back to the Website launch project chat, as in Anthropic's illustration.

*Switching it off.* Some time later, the user decides to stop messaging for Website launch. Messaging can be turned off for a project in that project's settings, so the user opens the settings for Website launch and turns it off there.

Two controls appear along the way: the permission request, which the user meets at the first message, and the off switch, which is found in the settings of the project concerned.